`runner.next_message` gives step-by-step control over the Ruby SDK's tool runner, which is in beta on the Claude API and runs the tools that Claude calls. One call covers one turn. When it returns, the assistant message and the tool result for that turn are already in `runner.params[:messages]`. `GetWeather` below is a tool class defined elsewhere.

```ruby
runner = client.beta.messages.tool_runner(
  model: Anthropic::Model::CLAUDE_OPUS_5_6,
  max_tokens: 1024,
  max_iterations: 10,
  tools: [GetWeather.new],
  messages: [{role: "user", content: "Is it windy in Chicago?"}]
)
message = runner.next_message
puts message.content
```